**Button reference: the labels on the way to the EFS terms**

This reference explains each label that an admin on Claude Platform on AWS can meet while getting access to Enterprise Frontier Safeguards (EFS, in beta). The starting point is the **Programs** page of the Claude Console, at platform.claude.com/settings/programs. None of it is needed if your Anthropic account team has already given your organization access.

| Label | Where it appears | What to do |
| --- | --- | --- |
| **Accept terms** | **Enterprise Frontier Safeguards** card on the Programs page | Click it to accept. |
| **Open Verification Portal** | Programs page | Click it when the card has no **Accept terms** button. |
| **Accept terms** | Verification Portal | Click it to accept. The portal can first ask you to confirm the program requirements. |
| **Apply** | The portal's **Enterprise Frontier Safeguards** card | Apply for EFS. |
| **View** | The same portal card | Your company has already applied, so look at the application's page. |
| **Finish setup** | The application's page | Click it to reach the terms. If it isn't shown, wait for the decision. |

The **Apply** step exists because EFS is open only to eligible organizations. One that Anthropic hasn't approved must apply before it accepts the terms.

Either **Accept terms** button affects more than the organization you're signed in to. Acceptance turns on the Compliance API, which starts recording activity, for your organization and for any other eligible organization linked to your profile at portal.anthropic.com. Organizations that you link to that profile afterward can get it too.

If the portal won't open, or if no row explains why you lack access, ask your Anthropic account team or contact support.